**Where the sign-in answers were saved**

Ingrid, a support technician, is helping a developer who completed Claude Code's guided sign-in for Google Cloud. She wants to see the saved project and region, opens `~/.claude/settings.json`, and finds no trace of them.

The wizard for Google Cloud's Agent Platform (formerly Vertex AI), reached from the login prompt or with `/setup-vertex`, has two possible destinations. It normally writes to `~/.claude/settings.json`. When the `CLAUDE_CONFIG_DIR` environment variable is set, it writes to `$CLAUDE_CONFIG_DIR/settings.json` instead. Ingrid should check whether the developer has that variable set and, if so, open `settings.json` in that directory. The wizard's values are in the `env` block of the file.